Twenty minutes into a screen share, two engineers at a ski-resort operator on Claude Enterprise are still paging through `platform.claude.com`. They want a credential that can list chats and projects, and they cannot even find the company's top-level organization there.

They are on the wrong site. The credential is a Compliance Access Key for the Compliance API, and it is created in claude.ai, on the **API** page under **Organization settings** (`claude.ai/admin-settings/api-access`). A primary owner or organization owner creates it.

The missing organization is expected. A Claude Enterprise tenant has one parent organization that centralizes identity, SSO and SCIM for the organizations under it, and that parent never appears in the Claude Console. It carries no workloads, no Claude API keys and no Admin API keys.